Arjun runs Claude Code in Manual mode and has an allow rule covering the `Artifact` tool. His metrics page is built from a file in his project. He asks Claude to fix a typo in a heading, and is surprised to get a permission prompt for such a tiny update.

The page is a Claude Code artifact, a live web page published from the session to claude.ai. In Manual or `acceptEdits` mode, when Claude makes a small change to an artifact's file that it can't edit without approval, Claude Code asks before publishing the change. A project file in Manual mode is exactly such a file. The allow rule for `Artifact` doesn't remove the prompt, because the edit to the file is what needs approval. Arjun approves the prompt, and the corrected page is published.